**`"toolset_name": "computer"` on failed actions**

`"toolset_name": "computer"` belongs on every result that your application returns for a member of `computer_toolset_20260801`, the computer use toolset in the Claude API, and failures are no exception. Members are the individual actions, such as `scroll` or `zoom`. When one of them fails, the `tool_result` block keeps `toolset_name`, sets `is_error` to `true`, and describes the problem briefly in `content`.

```json
{
  "type": "tool_result",
  "tool_use_id": "toolu_01Kf7k2WpB4zQx6sC9dR3hTf",
  "toolset_name": "computer",
  "content": "Error: Could not zoom into the requested region.",
  "is_error": true
}
```